A setup script that enables the same workload identity federation rule for the same workspace twice gets the existing enablement back on its second run. That behavior comes from the idempotency of the Claude API's Add Federation Rule Workspace endpoint (beta, `POST /v1/organizations/federation_rules/{federation_rule_id}/workspaces`). Because re-enabling hands back what is already in place, the script can send the request without first checking whether the rule was enabled for that workspace.